Samir, an in-house lawyer, has watched colleagues use Claude in open channels for weeks. His own recurring job, a weekly review of pending disputes, sits in a closed channel with three other people, and Claude is not among its members.

Claude Tag can join that private channel. In the channel, Samir types:

```
/invite @Claude
```

The command is needed only where Claude is not already a member. Once added, Claude does the usual channel work for the members only, and its replies are visible just to them. A sensible next step is asking `@Claude what can you access from this channel?` and then running the review. What Claude learns during the work is saved to that channel's notes and never to the workspace notes that it builds in public channels.